An operations analyst, Omar, deleted every stored record that named a particular Slack thread about a cancelled office move. Reading transcripts afterward, he still saw messages from that thread in a record that didn't name it.

Claude Tag keeps Claude's Slack work in sessions, and not every session is tied to one thread. When the `thread_id` in a session's `slack` field is `null`, the session belongs to a whole channel or direct message. It can hold messages from the threads there and answer in them. To remove the thread's messages from it, Omar has to delete that session through the Compliance API as well. The cost is wider than one thread, because that deletion removes the session's work in every thread and can't be undone. Session deletion is available on the Enterprise plan with the Compliance API enabled, through an endpoint in beta.